# How to add a Claude Code plugin hint to a Node.js CLI

These steps make a Node.js command-line tool suggest its plugin to Claude Code users. They apply only when the plugin is listed in `claude-plugins-official` or another marketplace with one of Anthropic's official marketplace names, which excludes `claude-community`.

**1. Choose a condition.** The suggestion is a one-line `<claude-code-hint />` tag that Claude Code reads from the tool's output. Print it only when `CLAUDECODE` or `CLAUDE_CODE_CHILD_SESSION` is present in the environment, so that people who call the CLI directly do not see it. The code below checks `CLAUDECODE`.

**2. Write the tag to stderr.**

```javascript
if (process.env.CLAUDECODE) {
  process.stderr.write(
    '<claude-code-hint v="1" type="plugin" value="example-cli@claude-plugins-official" />\n',
  )
}
```

Swap `example-cli` for the name your plugin has in the official marketplace.

**3. Skip any bookkeeping.** The CLI does not need to remember whether it has already printed the hint, and it can emit the tag on every invocation. Claude Code enforces the limits itself: a session shows one hint prompt at most, each plugin is prompted for once ever whatever the user answered, and prompts stop altogether after 100 plugins have been prompted for on that machine.

**4. Test both paths in a terminal.**

```shell
CLAUDECODE=1 example-cli
example-cli
```

The first command sets the variable, and the tag line should show up on stderr. The second command runs without the variable, and nothing extra should print.